Priya runs platform operations for a logistics company. Her nightly reporting job runs under a non-human identity, and that identity needs access to the analytics team's workspace. She tries her usual Admin API key, and it does not work for this task.

The call she needs is the Claude API's Create Service Account Workspace Member endpoint, which sits in the beta organization part of the API: `POST /v1/organizations/workspaces/{workspace_id}/service_accounts`. It adds a service account to a workspace with a given `workspace_role`. The endpoint does not accept Admin API keys at all. It requires an OAuth access token that carries the `org:admin` scope. Priya gets one by running `ant auth login --scope org:admin`, sends it in the `Authorization: Bearer` header, and puts `service_account_id` and `workspace_role` in the JSON body.